A crooked image can be straightened, a background can be blurred or removed, color and lighting can be adjusted, and a photo can be expanded or cropped from within a Claude conversation. Such edits can be made to a single photo or to many in bulk. They come from Adobe for Claude, whose Claude marketplace listing describes the capability as "Edit photos individually or in bulk".